`zoom/meetingsdk-auth-endpoint-sample` is a GitHub repository that the Zoom Meeting SDK Web skill describes as a signature generation backend, meaning a server that produces Meeting SDK signatures. The skill is part of the partner-built Zoom plugin in Anthropic's knowledge-work-plugins repository. Its list of sample repositories also includes `zoom/meetingsdk-web`, which it says holds the SDK source with `helper.html`.